The FlitIQ — FMCSA Carrier Intelligence plugin for Claude is limited to per-carrier lookups. Its marketplace listing sets the limit in these words: "Per-carrier lookups only — no bulk export or list-all-carriers operation." A user can ask Claude about a particular motor carrier, but the plugin cannot export carrier data in bulk or list every carrier.